Every request from a library's catalog assistant began failing with a 400 error on the day it moved from Claude Sonnet 5 to Claude Sonnet 5.5 (`claude-sonnet-5-5`). The developer had kept one old setting, `thinking: {"type": "disabled"}`, so that short lookups would start answering right away.

Claude Sonnet 5.5 rejects the `disabled` type. Deleting the parameter ends the error but misses the goal, because this model uses adaptive thinking (Claude decides when and how much to think) whenever `thinking` is omitted.

The type that fits is `between_tools`. It turns off up-front thinking, meaning the thinking that comes ahead of the response. Send it at `high` effort or below, and add no other field to the `thinking` object. In the Python SDK:

```python
import anthropic

response = anthropic.Anthropic().messages.create(
    model="claude-sonnet-5-5",
    max_tokens=1024,
    thinking={"type": "between_tools"},
    output_config={"effort": "medium"},
    messages=[{"role": "user", "content": "Suggest three novels about lighthouses."}],
)
```